**What your AWS account can tell you about Enterprise Frontier Safeguards**

With Enterprise Frontier Safeguards (EFS, in beta) on Claude Platform on AWS, the Amazon S3 bucket is yours, and so is the optional customer-managed key in AWS KMS. Three kinds of evidence are therefore visible from your side.

The first is the bucket's contents. Test requests without sensitive data lead to new objects under `slab/` or `safeguards-data/slab/` in the bucket set as **Sealed Safety Data storage**, as soon as that selection has taken effect. Real traffic waits until 10 minutes after the first such object. This signal fails when another workspace already writes to the bucket, and then the Anthropic account team should be asked before real traffic is sent.

The second is role activity. Setup creates IAM roles, and the `AssumeRole` calls into them are recorded in AWS CloudTrail. They are read in **Event history** in `us-east-2`, whichever region holds the bucket. Each call should originate in the Anthropic AWS account named by your setup file, and the Claude Console's setup files name `804820989669`.

The third is key activity. After a customer-managed key takes effect, CloudTrail lists `Encrypt` or `Decrypt` calls on it, though not one for every request. A call that your team didn't make should carry `aws-external-anthropic.amazonaws.com` in `userIdentity.invokedBy`. That value is the AWS service principal that your key policy allows.

The two CloudTrail checks answer one question, namely who reaches your bucket and key. A caller other than the expected ones is a reason to contact your Anthropic account team.